**The cost table in `/vendor-review`**

The output template of `/vendor-review`, a skill in Anthropic's Operations plugin (anthropics/knowledge-work-plugins), includes a cost table with three component rows. License or subscription is noted as per seat, flat or usage-based, implementation as one-time, and support or maintenance as included or add-on. Two total rows follow, one for Year 1 and one for three years.

```markdown
| Component | Annual Cost | Notes |
|---|---|---|
| License/subscription | $[X] | [Per seat, flat, usage-based] |
| Implementation | $[X] | [One-time] |
| Support/maintenance | $[X] | [Included or add-on] |
| **Total Year 1** | **$[X]** | |
| **Total 3-Year** | **$[X]** | |
```